"Why does English show 100% for all four models?" a developer asks while sizing up Claude for a multilingual job-interview practice app. She doubts that any model answers every test question correctly.

The figures are not accuracy rates. Anthropic reports Claude's multilingual performance as zero-shot scores, obtained without worked examples, on Global-MMLU. That benchmark extends the MMLU (Massive Multitask Language Understanding) test set to 42 languages. Each published score is a percentage of the same model's English score, which makes English 100% by definition for Claude Fable 5.2, Claude Opus 5.6, Claude Sonnet 5.6 and Claude Haiku 5.5.

For her app, the 98.8% shown for German on Claude Sonnet 5.6 means that the model reached 98.8% of its own English score when tested in German. It does not mean that 98.8% of the German questions were answered correctly.